`resources.memory_store.instructions` is an optional String attribute of `anthropic_beta_deployment`, the Anthropic Terraform provider's resource for a configured instance of an agent. It carries per-attachment guidance that tells the agent how to use that particular memory store. The text is rendered into the memory section of the system prompt, and its maximum length is 4096 characters.

```terraform
memory_store = {
  memory_store_id = "memstore_..."
  instructions    = "<how the agent should use this store>"
}
```